An attempt to remove the only member of an organization through Anthropic's organization Users API is rejected with HTTP status 400. Removal of that person becomes possible only after another member has been added. The rejection carries a `details` field of type `CannotRemoveLastMemberErrorDetails`, an object whose `error_code` is `"cannot_remove_last_member"`, and the error itself is named `cannot_remove_last_member`.